Claude Opus 4.7 has a reliable knowledge cutoff of January 2026. Anthropic uses this term for the date through which a model's knowledge is most extensive and reliable. A second date, the training data cutoff, is listed separately in the model's specifications, and for Claude Opus 4.7 it is also January 2026, so the two cutoffs fall in the same month.